Ingrid, a QA engineer, tests an agent app after someone edits a workflow file on the server. The downloaded bytes no longer match the recorded fingerprint, and a teammate proposes showing a warning and carrying on.

The Skills extension of the Model Context Protocol (MCP), `io.modelcontextprotocol/skills`, does not allow that. A skill is a directory with a `SKILL.md` file and optional supporting files, and its manifest records each file's URI, SHA-256 digest and byte size. The host application does not load or use the content in three cases: the lookup fails, approval is denied, or verification fails.

Ingrid's case is a verification failure caused by a changed manifest. Recovery has two parts. The host refreshes the skill entry, which `skills/get` does for a given URI, and it obtains any required approval again. Her test should confirm that the mismatched content never reaches the model.